**"Sidecar" means nothing on my VM. How do I run spiffe-helper there?**

Run it as a system service on the same machine as your workload. spiffe-helper is the utility that fetches a JWT-SVID (a signed SPIFFE identity token) from the SPIRE Agent, writes it to a file, and refetches it before expiry. For Workload Identity Federation with the Claude API on virtual machines and bare-metal hosts, the service takes the place of the sidecar container used in Kubernetes. Point both the helper and the workload at a shared directory. The helper writes the token file under its `cert_dir` setting, so that is the directory to share.